WRTN's AI companions are built on Claude's conversational abilities and are developed to hold meaningful dialogue while maintaining appropriate boundaries. They differ from WRTN's story characters, which have specific storytelling roles. In Anthropic's case study on WRTN, CPO and co-founder Djay Lee said the companion experiences aim to create "a new form of socialization between a human and an AI." WRTN tests different models to ensure that these interactions feel natural, meaningful and safe.